**Q: So the `slack/` Managed Agents quickstart needs neither a database nor a long-lived connection. Have I got that right?**

Yes. The `slack/` project in Anthropic's claude-quickstarts repository answers `@mentions` in Slack with a threaded reply, over a stateless webhook bridge written for Bun, with no database and no held connection.

The incoming Slack event creates a Claude Managed Agents session, and the channel and thread are stored in the session's `metadata`. The handler acknowledges the event inside Slack's 3-second window. When the `session.status_idled` webhook arrives, the bridge reads the channel and thread back out of that metadata and posts the reply there.